**Q: I pasted the snippets from the Rust MCP "Build an MCP client" tutorial into `src/main.rs` and it won't compile. Do they have to be in a specific order?**

Order doesn't matter in Rust, but scope does. Check where each item of the Model Context Protocol (MCP) client sits:

- The single `impl MCPClient` block holds the methods `new`, `validate_tool_output`, `connect_to_server`, `process_query`, `request_model`, `chat_loop` and `cleanup`. It closes after `cleanup`.
- The `impl Message` block holds the methods `user` and `assistant`.
- `block_type`, `main` and `convert_tools` are free functions outside both `impl` blocks.

Compare your file with the complete example at `mcp-client-rust/src/main.rs` in the `modelcontextprotocol/quickstart-resources` repository on GitHub. Then check the formatting and confirm that it compiles:

```bash
cargo fmt --check
cargo check
```